**anthropics/riv2025-long-horizon-coding-agent-demo**

The GitHub repository anthropics/riv2025-long-horizon-coding-agent-demo contains an autonomous coding agent that builds full-stack web applications from GitHub issues. It relies on AWS Bedrock AgentCore and the Claude Agent SDK. The repository was built for the AWS re:Invent 2025 demo and is now archived and no longer maintained. Its code is provided as-is for reference: no further updates, bug fixes or security patches will be made, and issues and pull requests will not be reviewed.